**Making a template-based plugin skill available for Claude to invoke**

An author who starts from the template skill in Claude Code's "Create your first plugin" guide may find that Claude never picks up the skill for a plain request, although the typed `/<plugin>:<skill>` command runs it. The template itself explains this behavior, because it sets `disable-model-invocation: true`. Deleting that line is the fix for a skill that is meant to be invoked by Claude without a typed command.